Yuki, a front-end developer, added three preferences to `~/.claude/settings.json` and none took hold. She wanted proposed edits to stay in her terminal, a bare `claude` command to open her agents overview, and Chrome connected from the start.

The keys were in the wrong file. Claude Code keeps these three in the global config, `~/.claude.json`, rather than in a settings.json file:

- `diffTool` chooses whether Claude's proposed file changes open in the VS Code or JetBrains diff viewer or stay in the terminal.
- `defaultToAgentsView` opens agent view instead of a new conversation when you run `claude` with no arguments.
- `claudeInChromeDefaultEnabled` turns on Chrome integration when a session starts, in the interactive CLI and the VS Code extension.

The two paths look alike, but `~/.claude.json` and `~/.claude/settings.json` are separate files. Yuki moves the keys to the first one.